**Can the first user message ride along with Managed Agents session creation? (Python)**

It can, through the optional `initial_events` array. Events listed there are sent at creation and processed in order, so creating the session and making the first send become one call.

```python
session = client.beta.sessions.create(
    agent=AGENT_ID,
    environment_id=ENVIRONMENT_ID,
    initial_events=[
        {"type": "user.message", "content": [{"type": "text", "text": "List the failing tests."}]},
    ],
)
```

Claude Managed Agents accepts only `user.message` and `user.define_outcome` here, up to 50 events. If any event fails validation, the whole request is rejected and no session is created. A non-empty list creates the session directly in `running` without passing through `idle`, so check `status` on the create response instead of waiting for a transition.